**Self-hosted Agent Proxy key: confirming its destination in Kubernetes**

The key for Claude Code's self-hosted Agent Proxy needs a confirmed destination before you issue it, when the proxy runs in a Kubernetes pod. That destination has three parts: the cluster context, the namespace, and the name of the Secret that will hold the key. Confirm all three, and also check that `kubectl` can reach the namespace. In the example Deployment, the namespace is `agent-proxy` and the Secret is named `agent-proxy-key`. Issue the key only after these checks.